**When earlier reasoning carries forward in a Claude conversation**

Rewriting the system prompt, altering the tools or editing a prior message stops Claude from using the thinking blocks (its earlier reasoning) that come after the change. Blocks that the current model cannot read go unused too. This rule is called preserved thinking. Summarizing older messages through on-demand compaction in the Messages API does not always cost the retained turns their thinking blocks: on models that have preserved thinking, those blocks can remain valid when stated conditions are met.